A platform engineer named Tobias gave his team a plugin whose script stops risky shell commands. A colleague then opened a session on the build server from Claude Desktop over SSH, and a command that the script should have stopped went straight through.

The script is run by a plugin hook, and Claude Desktop omits some plugins' hooks when it copies plugins to a remote machine. Having the plugin installed is therefore not enough to count on the block in an SSH session.

For a plugin's hook to block actions in Claude Desktop SSH sessions, Tobias defines it in Claude Code managed settings on the remote machine: that machine's managed settings file or its Claude Code mobile device management (MDM) policy. He repeats this on each remote machine, and copies the hook's scripts there too. The hook still isn't tamper-proof, since it runs under each user's own login.